Priya leads a backend team whose integration tests depend on a staging database and a package registry that answer only inside the company network. Her developers like starting Claude Code tasks from the browser, but those tasks run on Anthropic's infrastructure by default, outside that network.

A Claude Code self-hosted environment fits this case. It executes Claude Code cloud sessions, meaning sessions that run somewhere other than the developer's machine, on infrastructure the organization operates. The sessions Priya's team already starts would execute inside her network and reach internal services from there. For developers, the experience is otherwise the same, apart from the feature's documented limitations and known issues.

Self-hosted environments are in public beta on Team and Enterprise plans and are off by default, so an Owner of Priya's organization has to enable them first.